**Code Review Checklist for Zoom Video SDK Linux Bots**

A reviewer reading C++ code for the Zoom Video SDK on Linux can compare it against the guarded patterns that the Zoom plugin's `video-sdk/linux` skill (repository anthropics/knowledge-work-plugins) demonstrates. In each item, `video_sdk_obj` is the SDK object from which helpers are fetched.

1. **Is cloud recording guarded?** The helper comes from `video_sdk_obj->getRecordingHelper()` and has the type `IZoomVideoSDKRecordingHelper`. A call to `startCloudRecording()` should sit behind the test `canStartRecording() == ZoomVideoSDKErrors_Success`.

2. **Is live streaming guarded, with all its arguments?** `getLiveStreamHelper()` returns an `IZoomVideoSDKLiveStreamHelper`. Look for `canStartLiveStream()` compared with `ZoomVideoSDKErrors_Success`, followed by `startLiveStream()` receiving the RTMP URL, the stream key and the broadcast URL, in that order.

3. **Is the language list validated?** Code may skip setting a spoken language for live transcription, because that step is optional. Where it does set one, the result of `getAvailableSpokenLanguages()` should be confirmed non-null with `GetCount() > 0`, and `setSpokenLanguage()` should receive the value of a list item's `getLTTLanguageID()`.

4. **Are callbacks kept short?** The SDK invokes callbacks on its own internal threads. Heavy operations do not belong in them, and asynchronous work should pass through message queues.

5. **Does any callback call `cleanup()`?** None should.

6. **Is queued raw data reference counted?** Raw data that will be processed later is retained with `AddRef()`, provided `CanAddRef()` allows it, and given up with `Release()` once the work is finished.

```cpp
if (data->CanAddRef()) {
    data->AddRef();
    // Queue for processing
    data->Release(); // When done
}
```